**Q: The MongoDB RAG demo answers like a VC analyst. Where's that persona set?**

It is set in the `system` parameter of `client.messages.create`. The Claude Cookbook tutorial "How to build a RAG system using Claude and MongoDB" (March 2024) calls `claude-opus-5-5` through the `anthropic` Python client and passes this argument, with the spelling as published:

```python
system="You are Venture Captital Tech Analyst with access to some tech company articles and information. You use the information you are given to provide advice."
```

That text tells Claude to act as a Venture Capital Tech Analyst with access to tech company articles and to use the information it is given to provide advice. The user's query and the articles retrieved from MongoDB are sent separately, in the user message.